**Two fields called `id` in one Enterprise Frontier Safeguards webhook? Which is which?**

They sit at different levels. Here is an example `user_profile.program_status_updated` payload from Claude Platform:

```json
{
  "type": "event",
  "id": "whe_8c1d3e7a2f9b4d6e0a5c7f1b3d9e2a4c",
  "created_at": "2026-11-20T17:02:41Z",
  "data": {
    "type": "user_profile.program_status_updated",
    "user_profile_id": "uprof_011CZkZCu8hGbp5mYRQgUmz9",
    "id": "uprof_011CZkZCu8hGbp5mYRQgUmz9",
    "organization_id": "org_011CZkZBj9RsYd3wNcHvKq6t"
  }
}
```

The top-level `id` begins with `whe_` and sits beside `"type": "event"` and the `created_at` timestamp. Inside `data`, the `id` repeats the `uprof_` value from `user_profile_id`, which names the customer's user profile. `type` is doubled too: the event name appears in `data.type`, not at the top. The remaining field, `organization_id`, begins with `org_`. No field reports the Enterprise Frontier Safeguards status.